# Self-test: which key protects what in a customer-owned bucket?

These exercises concern a Claude Platform workspace that combines two features. With customer-owned storage, data is written to a bucket you own. With a customer-managed key (CMEK), Anthropic encrypts your data under a key held in your key management service.

**1. How many keys does such a workspace involve, and where does each come from?**
Two. The bucket's key is made along with the bucket, when you create the bucket and roles, and it encrypts the bucket. The customer-managed key is made in your key management service, encrypts your data, and is the one attached to the workspace.

**2. Can a single key fill both jobs?**
No. Don't use the same key for the bucket and for the workspace.

**3. In what order is Sealed Safety Data, one of the data types in the bucket, encrypted?**
First, Anthropic encrypts the content under the customer-managed key, before writing anything to the bucket. Second, your storage service encrypts the stored object under the bucket's key.

**4. The customer-managed key has stopped working, but the bucket's key is healthy. Can Anthropic decrypt stored Sealed Safety Data?**
It can't. The inner layer depends on the customer-managed key, so the state of the bucket's key makes no difference.

**5. Two other data types in the bucket are Transcripts and Safety Cases. Do they get the same two layers?**
They get one. The bucket's key alone encrypts them, and the customer-managed key plays no part in encrypting those objects.